Answers given in a December 2025 research interview stay out of the participant's Memory and play no part in personalizing later conversations with Claude. While the interview is taking place, however, Claude may draw on information from the participant's earlier conversations, on the condition that the person has Memory enabled. These rules govern sessions completed that month in Anthropic Interviewer, Anthropic's research survey tool for the Claude Free, Pro and Max plans.